# Before you adopt: status and data handling of self-hosted memory stores

Memory stores in self-hosted sandboxes are part of Claude Managed Agents. Sessions attach up to 8 stores, and a worker on your own infrastructure downloads them and syncs changes back. The questions below settle what terms the feature comes under.

**Is it generally available on any model?**
No. It is in beta on every model, so choosing a different model doesn't change its status.

**Where is it offered, and what must requests carry?**
It is available on the Claude API through Managed Agents. The required beta header is `managed-agents-2026-04-01`.

**Is it eligible for zero data retention (ZDR)?**
Managed Agents is not eligible for ZDR, with one exception: self-hosted Managed Agents under Legacy ZDR. Running the sandbox yourself is not enough, because the exception also depends on Legacy ZDR.

**How long do transcripts last?**
Sessions are stateful resources, and their transcripts persist until you delete them.

**Is it eligible for HIPAA?**
No. The HIPAA status of Managed Agents is not eligible, and it covers every sub-feature, memory stores in self-hosted sandboxes among them.

**Which endpoints do these data-handling terms apply to?**

| Endpoint | ZDR | HIPAA |
| --- | --- | --- |
| `/v1/agents` | Not eligible, apart from the Legacy ZDR exception | Not eligible |
| `/v1/sessions` | Not eligible, apart from the Legacy ZDR exception | Not eligible |
| `/v1/environments` | Not eligible, apart from the Legacy ZDR exception | Not eligible |